**Two server versions share one chat**

During a rolling deploy, a fitness-coaching app runs old and new backend builds side by side, and the builds set one request option differently. Chats begun on an old server fail with a 400 when the next turn lands on a new one.

The app uses message threads on the Claude API's Messages API (beta, header `message-threads-2026-08-12`), where the server stores the conversation between turns. Certain request fields are fixed: a thread expects them to match on every later turn. When one differs from the stored value, the API returns `error_code` `thread_fingerprint_mismatch`, and the error message names the offending fields.

There are two fixes. Save the values used on each chat's first request and resend those, or adopt the new value by starting a new thread, sending the full conversation with `"thread": {"type": "create"}`.